A refused Agent Proxy key has two possible symptoms in Claude Code's self-hosted Agent Proxy. On a machine that already has the proxy downloaded, look at the health listener: `/readyz` answers 503. On a machine where the proxy still has to be downloaded, a key that has expired or was mistyped, or a version that is no longer supported, ends `claude self-hosted-agent-proxy run` with exit status 78, which signals that restarting won't fix the problem.